**String or object when setting the compliance state**

A caller who turns the Compliance API on or off through the Claude API can express the wish in two ways. One is a plain string, `"enabled"` or `"disabled"`, and the other is an object with a `type` key holding one of those words. Code that parses the reply should expect the object, because that canonical form always comes back. Both spellings fill `state` (`ComplianceSettingsStateParam`) in the body of `POST /v1/organizations/compliance_settings`.

```json
{"state": "disabled"}
```

```json
{"state": {"type": "disabled"}}
```